**The developer can still reach the MCP server**

Blocking a person is a different outcome from blocking one of their agents. Picture a developer who wrote a ticket-sorting agent and can also use a summary agent, both allowed by the authorization server for the same MCP server. Cutting off the ticket-sorting agent leaves the developer free to work through the summary agent. That is a limit of the procedure for stopping access under a workload authorization grant, a beta feature of self-hosted Claude Managed Agents: it stops the agent, not its author.